**`in_span` or `inject`: two routes for linking Claude API spans in Ruby**

`in_span` and `inject` are the two OpenTelemetry calls behind connecting Claude API spans to a Ruby application's own traces, and the choice depends on how the request is sent. Code that uses the Anthropic SDK makes the call inside one of the application's spans. Code that uses raw HTTP or another client injects the active span's trace context into the request headers.

```ruby
# with the Anthropic SDK
tracer.in_span("summarize_issues") do
  # ... SDK call ...
end

# without the SDK
OpenTelemetry::Trace::Propagation::TraceContext.text_map_propagator.inject(headers)
```